`agent_proxy_hook_answered` is the log line that confirms an installed request hook is working in Claude Code's self-hosted Agent Proxy. The request hook is the `request` executable that can block or answer requests. From a session, send one request that the hook blocks or answers, aimed at a path that doesn't exist or another safe target. Then check that the request's `agent_proxy_hook_answered` line has a `reason` of `block` or `respond`. A 403 alone isn't proof, because Anthropic's check can also produce one.